**Q: I'm new to the litigation-legal plugin from anthropics/claude-for-legal. I don't have a patent case, I just want to know what we're still missing to prove one of our claims. I assume the claim-chart skill is only for patent people?**

No, your question is one the skill is written for. Its description names "what are we missing to prove [claim]" as a reason to use it. The `claim-chart` skill is also meant for requests for a claim chart, an element chart, a proof chart, an infringement or invalidity contention, or element-by-element mapping. Patent work is one of its two modes. The other builds a civil element chart for any cause of action or defense.